**Why does my agent want approval every time it calls an MCP tool?**

*I hooked a server up to my Claude Managed Agents agent, and each tool call needs a confirmation. Did I misconfigure something?*

You're seeing the default. In Claude Managed Agents (beta), an `mcp_toolset`, the `tools` entry that exposes a Model Context Protocol (MCP) server's tools, uses the permission policy `always_ask` unless you change it. Under `always_ask`, the user must approve every MCP tool call before it runs.

To get different behavior, set `permission_policy` on the MCP tools; it is one of the three fields an entry in the toolset's `configs` array accepts, alongside `name` and `enabled`. Amazon Bedrock is a separate case, because its default permission policy differs.